# How to get an answer from a Claude Code session on another machine

Suppose a migration is running in Claude Code on your desktop and you are working on a laptop. Cross-session messaging lets the laptop's Claude send text to the desktop's Claude, and these steps make a reply possible.

1. **Check the version.** Starting a conversation with a session on another of your machines needs Claude Code v2.1.225 or later. Messaging on native Windows needs v2.1.234 or later.
2. **Connect the laptop session to Remote Control before anything is sent.** A reply needs a reply address, and the message carries one only when your own session is connected first. Without the connection the message is one-way: the desktop's Claude gets your session's name but has no way to answer.
3. **Look at the target's row in `/list-agents`.** A status of `offline` means the desktop session lost its Remote Control connection. You can still send, but delivery waits until that machine reconnects.
4. **Tell Claude what to ask.** Claude writes the message and calls `SendMessage` itself.

```text
Ask the migration session on my desktop whether the migration finished
```

The message passes through Anthropic servers and reaches the desktop over that machine's Remote Control connection.

## If the target is a cloud session

A message to a cloud session also goes through Anthropic servers, directly to that session, and it does arrive. The cloud session can't answer a message from another machine with `SendMessage`, even when a reply address is attached, and the same is true of a cloud session on a self-hosted runner. Open its transcript at claude.ai/code to read how it responded.